**Why a hook's post to its own Claude Code session is delivered or held**

A hook or Bash command that posts back into its own Claude Code session may be delivered directly or may wait for approval. Direct delivery happens when `crossSessionInbound` has no applicable value and Claude Code confirms the sender is a child of that session. Without process evidence or a token to confirm it, the post is handled as one claiming no permission class, which a session bypassing permission prompts holds. Everything else arriving on the inbox socket follows the usual inbound controls for peer messages; this one exception is called an own-child message.